**`/phone/fax/logs/{faxLogId}` (Zoom Phone API)**

`/phone/fax/logs/{faxLogId}` is the Zoom Phone API path for one fax log. The Phone reference in the partner-built Zoom plugin for Claude lists three methods on it: GET returns the log's details, PATCH updates its read status and DELETE removes it. A longer path beneath it, which also takes a `fileId`, downloads the fax file.

```
GET    /phone/fax/logs/{faxLogId}                GetFaxLogDetails
PATCH  /phone/fax/logs/{faxLogId}                UpdateFaxLogReadStatus
DELETE /phone/fax/logs/{faxLogId}                DeleteFaxLog
GET    /phone/fax/logs/{faxLogId}/file/{fileId}  Downloadfaxfile
```